**Got `connector_unavailable` from the API. I figure an owner can just switch it on in claude.ai instead, like with the setup error?**

That won't work here. In the beta Connectors API on the Claude Platform, `connector_unavailable` (HTTP status 400) means the connector cannot be enabled for your organization by either route, the API or claude.ai. Example causes are that the connector directory no longer lists it, or that the directory does not offer it to your organization. This differs from `connector_requires_setup`, where an owner can finish the job in claude.ai. Anthropic's documentation advises denying the Connector Request so that the members waiting on it get an answer.